**Step 1 artifacts in the Claude Code Migration Kit**

Step 1 of Anthropic's Claude Code Migration Kit, "create the map and the rules," produces three files:

- The rulebook, `migration/RULEBOOK.md`, copied from `templates/`.
- The gap inventory, `migration/inventory.tsv`, created by prompt 02.
- The work manifest, `migration/manifest.tsv`, written by prompt 01's closing action through `scripts/make_manifest.py` and used as input to Step 3, translation.

The kit's CLAUDE.md also lists the dependency map. It is created by `scripts/depmap_*` and stored in `migration/depmap/` as edges.tsv, order.txt and cycles.txt.